**Worked Example: Moving a Recipe Catalog to Atlas with MongoDB Atlas (Managed MCP)**

Suppose a developer keeps a recipe catalog in a SQL database and is moving it to a MongoDB Atlas cluster. This hypothetical project shows where parts of MongoDB Atlas (Managed MCP), a plugin in the Claude marketplace, would fit according to its listing.

**Step 1: Sign in.** The developer signs in with an Atlas account. The plugin's listing says this opens the way to exploring data, managing collections, optimizing queries, and generating code with MongoDB best practices. It also allows management of Atlas resources such as the cluster, the project, database users, and network access.

**Step 2: Reshape the data.** Migrating from SQL is one of the stated uses of `mongodb-schema-design`, a skill about schema patterns and anti-patterns in MongoDB. The developer could return to it to design new data models, review the schema, or troubleshoot performance issues that schema problems cause.

**Step 3: Ask for a query.** With recipes loaded, the developer describes a lookup in everyday words, such as counting recipes per cuisine. The `mongodb-natural-language-querying` skill writes read-only `find` queries or aggregation pipelines from requests like this, and it uses collection schema context and sample documents to do so.

**Step 4: Add search.** When the developer wants visitors to search the catalog, `mongodb-search-and-ai` applies, since its description says to use it for any question about MongoDB search. It covers three kinds: Atlas Search, which is full-text; Vector Search, which is semantic; and Hybrid Search.